Lawyers typically redline contracts and collaborate on them in Word, so a deliverable in another format would have to be converted before anyone could use it in that workflow. A legal team working with Claude can skip that conversion. Claude reads and analyzes the Word files it is given, and it can return its output as .docx as well.